# The vocabulary of Claude Code self-hosted environments

Self-hosted environments, a public beta on Team and Enterprise plans that is off by default, let an organization execute Claude Code cloud sessions on its own infrastructure. Four terms describe the system.

An **environment** is a named group of your runners. It is managed on the **Cloud environments** page in claude.ai admin settings. It is also the unit of routing: a session is sent to an environment, never to a particular runner.

A **runner** is the long-lived process that you deploy, start, and manage on your own infrastructure. It registers with the environment, receives a runner token, and then polls for sessions.

The **environment secret** is what makes that registration possible. It is one shared credential that runners use to authenticate and register with the environment. The admin UI labels it **environment key** and shows it only once, when the environment is created.

A **session** is one Claude Code task. It may be started from claude.ai, from the mobile app, or from another Anthropic surface such as a scheduled task or an agent. The runner spawns a child Claude Code process for each session, and the session runs in that process.

One concept has two spellings. The admin settings say "environment", while machine-facing names say "pool":

| Where you see it | Name |
| :- | :- |
| The environment in API fields, token claims, and metric names | `pool` |
| The environment ID in those places | `pool_id` |

Flag names that use `pool` also exist, but they are deprecated.